**`wait_answer`: the text that answers a wait call**

`wait_answer` is the content of the `tool_result` that Anthropic's Python example loop sends for each `wait` call when using Claude async tools on the Messages API. Its text depends on whether late results (outcomes of finished background calls) are ready, calls are still running, or neither holds. `held_seconds` is how long the loop waited.

```python
if late_results:
    wait_answer = "A result arrived."
elif running:
    wait_answer = f"No news. The wait ended after {held_seconds} seconds."
else:
    wait_answer = "No call is running."
```

The loop answers wait calls after every new call in the response has started.